**Production's JWT has `sub` set to `workload:prod:claude-integration-backend`. Staging gets a different subject from the same identity provider. Can staging authenticate as our Claude Platform OAuth app?**

That depends on your app's client authentication settings. The `sub` claim of a client assertion is the back end's subject. If the app has a subject pattern, the subject must match it, so staging passes that check only when the pattern covers its subject.

The general rule in Claude Platform OAuth (beta) is that `auth.claude.com` accepts any JWT from your identity provider that matches the app's subject pattern and claim conditions. If staging's JWT satisfies both and meets the other assertion requirements, it's accepted. To keep staging out, narrow the pattern or the conditions.